# Why Claude calls tools efficiently from code

Programmatic tool calling is a Claude API feature in which Claude writes code that calls your tools from inside a code execution container. It requires the code execution tool at version `code_execution_20260120` or later and a supported model, such as Claude Opus 5.6 or Claude Sonnet 5.6.

The design draws on Claude's training, which includes a large amount of code. Each tool is presented as a callable Python function, so a multi-step workflow can be written as a program. Passing one call's output to the next, looping over a list and branching on a condition are all plain Python control flow, and none of them needs its own round trip through the model.

Two benefits follow. The first concerns the context window: Claude's code can filter or aggregate a large tool output, or write it to a file, and only the final output of the code reaches the context. The second is latency, which falls because the model is not sampled again between the tool calls that happen within one code execution.

Consider a budget check across 20 employees. One script performs all 20 lookups and returns only the people who went over their limit.

The latency benefit applies within a single code execution, which fits the performance advice to batch similar operations into one execution whenever possible. When several related requests build on each other, reusing the same container keeps its state available from one request to the next.